"[Retiring] Intuit QuickBooks" will be deprecated in January, according to the Intuit QuickBooks listing on claude.com. The listing tells anyone who uses [Retiring] Intuit QuickBooks to connect Intuit QuickBooks, which migrates them and lets them keep using QuickBooks in Claude.